**Runbook: the monthly busiest-callers review for Claude API traffic**

*Purpose.* List the identities that sent the most requests last month, using the beta Usage and Cost Analytics API on Claude Platform. An *actor* is whoever a request is attributed to, such as a user, a service account, or an API key.

*Step 1: set the month.* Use the first instant of the month as `starting_at`, which is inclusive, and the first instant of the next month as `ending_at`, which is exclusive. September 2026 runs from `2026-09-01T00:00:00Z` to `2026-10-01T00:00:00Z`. Write both as RFC 3339 timestamps with a UTC offset.

*Step 2: for backfills, check the start date.* `starting_at` can't precede January 1, 2026, and must also lie within the last 456 days.

*Step 3: run the query in Python.*

```python
import itertools
import anthropic

client = anthropic.Anthropic()

rows = client.beta.organization.analytics.usage.list(
    starting_at="2026-09-01T00:00:00Z",
    ending_at="2026-10-01T00:00:00Z",
    group_by=["actor"],
    order_by="requests",
    limit=25,
)

for row in itertools.islice(rows, 25):
    print(f"{row.group.actor}: {row.usage.requests}")
```

The SDK fetches further pages as you iterate, so `limit` sets only the page size. The `islice` call is what stops the list at 25.

*Step 4: keep `order_by` explicit.* Without it, `GET /v1/organizations/analytics/usage` ranks by `total_tokens`, which surfaces heavy token consumers instead of frequent callers. The other accepted values are `output_tokens`, `uncached_input_tokens`, and `time`.

*Step 5: if someone asks for spend instead.* Switch to `GET /v1/organizations/analytics/cost`, which ranks by `amount` by default and also accepts `list_amount` or `time`. It offers no ranking by `requests`.

*Note.* Usage that can't be attributed to any identity arrives with `actor: null`.